Sofia is building a set of Claude Code plugins for her robotics lab. Nothing is ready to publish, and she would rather not push half-finished work to a hosted repository just to try it out.

A plugin marketplace can come from her own disk. In the `extraKnownMarketplaces` setting, which registers marketplaces by name, the `directory` type points to a local filesystem `path`. Development is one of its two intended uses.

```json
{
  "extraKnownMarketplaces": {
    "lab-dev": {
      "source": {
        "source": "directory",
        "path": "/home/sofia/lab-marketplace"
      }
    }
  }
}
```

The second use is a marketplace that an organization deploys to each machine. If the university's administrators later copy the finished folder onto every lab workstation, the same `directory` type can point to that deployed location. It differs from the `file` type, whose `path` leads to a `marketplace.json` file itself.